**Q: Why isn't the advisor tool simply switched on for every Messages API call? Having to send a dated string feels odd to me.**

The advisor tool is still in beta, and that string is how you opt in. On Claude Platform, a beta header gives you access to an experimental feature or a new model capability before it becomes part of the standard API.

For the advisor tool, the value that opens it up on the Messages API is `advisor-tool-2026-03-01`. Send that header and add a tool of type `advisor_20260301`, with the advisor model, to the request's `tools`. A faster, lower-cost executor model can then ask a higher-intelligence advisor model for a plan or course correction mid-generation. The feature works on select models only.